`read:plugins` is a scope for Enterprise Admin API keys in Claude Enterprise organizations. It grants every `GET` endpoint of the Plugins API, such as listing plugins, versions, installation settings, shares and marketplaces. Archive downloads, which fetch a plugin version's files, are included. The scope also grants marketplace validation, the check of marketplace content before a marketplace is connected.